Anti-automation measures, which some websites may have, are one possible reason for failing browser actions. Two suggested responses are to test functionality on simpler sites before others and to check the browser view for what is going on. This guidance belongs to the troubleshooting notes in the README of browser-use-demo, the Browser Automation Demo in Anthropic's claude-quickstarts repository.